A commercial lawyer at a software company has a negotiation call tomorrow morning, and the customer has just sent over its own version of the agreement. Her team keeps a playbook, its own guide to the terms it wants, and she needs to see where this draft departs from it.

Harvey's contract review feature is described for this case in its Claude Marketplace listing. Harvey is a legal AI platform powered by Claude, and the listing says a user can run any agreement against the playbook and get a redline, meaning a marked-up version of the text, in minutes. The stated purpose is preparation: "You see what to push on before you get to the table." She would run the customer's draft against her playbook and read the redline before the call.